A platform engineer has just learned that a shared proxy, and not her deploy system, is the identity hitting a webhook receiver. The quickest fix would be to give the proxy broad access to the whole receiver. The fictional worked incident in the On-Call Kit's deploy-rollout triage reference, from Anthropic's anthropics/oncall-kit repository, handles the same situation more narrowly. There, the receiver had been rejecting webhook calls with 403 because it saw the forwarding proxy's service identity, which was never granted. The fix was a grant for the proxy's identity, deliberately scoped to the single webhook path. The reference is explicit about the reason for that limit: "the narrow scope is a security decision, not a convenience." Following that example, the engineer would grant the proxy's identity access to the one path the webhook needs.